Automatic import in Claude Desktop 5.11492.0 or later runs in the background. When an admin has it turned on in the Enterprise Admin Console, the app migrates users' earlier work so it appears under the organization, and it leaves the originals where they were. Because both the original and the copy remain on the device, migrated sessions use disk space a second time.